**Building an agent that fixes bugs on its own**

Suppose a developer wants a program that can read source files, spot the bugs in them and apply the fixes, with nobody stepping in along the way. Anthropic's tool for writing this kind of autonomous AI agent is the Claude Agent SDK. Teams can choose between a Python version and a TypeScript version. Bug fixing is one example of what such an agent can do, and it is the task that the SDK's quickstart uses.